**I'm new to Anthropic's Tunnels API. What can I actually do with certificates there?**

The Certificates resource of the Tunnels API has four operations. Create Tunnel Certificate and Archive Tunnel Certificate use POST, while Get Tunnel Certificate and List Tunnel Certificates use GET. In the order create, get, list and archive, the endpoints are:

```
POST /v1/tunnels/{tunnel_id}/certificates
GET  /v1/tunnels/{tunnel_id}/certificates/{certificate_id}
GET  /v1/tunnels/{tunnel_id}/certificates
POST /v1/tunnels/{tunnel_id}/certificates/{certificate_id}/archive
```

Every path includes `{tunnel_id}`, and the get and archive paths also include `{certificate_id}`. All four operations belong to an API in research preview, which requires the `anthropic-beta: mcp-tunnels-2026-06-22` header and may change without a deprecation period.